**Q: Does cURL pick up my Claude login the way the SDK does? I ran `ant auth login` once and expected every tool on the machine to be covered.**

It doesn't. After you sign in with the `ant` CLI, Anthropic's command-line tool, the stored access token is found automatically only by the Claude SDKs and by the CLI itself. cURL has to be handed the token, and it needs it on every request to the Claude API. Add this option to each `curl` command:

```bash
-H "Authorization: Bearer $(ant auth print-credentials --access-token)"
```

The shell runs `ant auth print-credentials --access-token` first and places its output in the `Authorization` header as a bearer token. That token covers the workspace you selected at sign-in.